**File upload controls in Claude artifacts**

A file upload control can be part of a Claude artifact, letting people add files such as images, PDFs, or spreadsheets saved as CSV. The artifact's owner can upload, and so can people in your organization who have edit access. A single file can be up to 20 MB, or 2 MB for an SVG image, and one artifact holds up to 5000 files and 1 GB in total. Uploads belong to artifact storage, offered on Pro, Max, Ultra, Team, and Enterprise plans on the web and Claude Desktop. Legacy artifact storage accepts no files.